**Q: My data lives in Google Sheets and a few CSVs. How do I get it into Claude Sheets, and back out later?**

Claude Sheets, the beta spreadsheet inside Claude, can import a CSV file, import from Google Sheets, and import from Excel. Pasting from Excel or Google Sheets works too.

To download a sheet, export it as an .xlsx or CSV file. PDF export isn't available yet. If you want to continue working in another tool, use "Send to." One limit to plan around is that sheets can't pull live data from connected apps.